Whether a model upgrade raises or lowers cost per solved task can depend on the effort level. Take 463 of the 478 problems in Anthropic's SWE-bench Pro subset, where scores do not line up with the public leaderboard. The baseline, Claude Fable 5.1 at its default, was 92.4% solved at $1.17 USD per solved task. Moving to Claude Fable 5.2 at `high` raised both numbers, to 96.3% and $1.39 USD. Setting Fable 5.2 to `low` gave 94.6% at $0.39 USD: more tasks solved than the baseline, for roughly a third of its cost.